**`inference_data_privacy` spellings across SDK languages**

`inference_data_privacy` is the Claude Admin API workspace setting that holds Enterprise Frontier Safeguards (EFS, beta) options such as the customer-owned Google Cloud Storage bucket. Four SDK languages spell it differently:

| Language | Name |
| --- | --- |
| Java | `inferenceDataPrivacy` |
| PHP | `inferenceDataPrivacy` |
| C# | `InferenceDataPrivacy` |
| Go | `InferenceDataPrivacy` |

Python code passes it as `inference_data_privacy`.